**The `claude-code` import in a Claude Code mod**

`claude-code` is the one bare import that a Claude Code mod is allowed to use, and it supplies types and a few helpers. Everything else a mod imports has to be a file inside the plugin directory, referenced by relative path:

```javascript
import { name } from './file.js'
```

The rule is one of several that let static analysis find every hook and call in the mod, a plugin with a hooks module for Claude Code v2.1.287 or later.